Context editing in the Claude API clears old tool uses or thinking from a conversation. Its job is to make room in the context window, and it should not be treated as a way to save money. Every clearing pass rewrites the cached conversation, which works against prompt caching. In the run Anthropic measured for its platform documentation, context editing cost more than it saved, so the reason to enable it is window space.